Sorting product feedback into fixed fields from PHP needs no hand-written JSON schema. The Claude PHP SDK reads a class's PHP 8 property types, derives the schema for structured outputs (JSON replies from Claude that follow a schema), and transforms it.

```php
use Anthropic\Lib\Concerns\StructuredOutputModelTrait;
use Anthropic\Lib\Contracts\StructuredOutputModel;

class Feedback implements StructuredOutputModel
{
    use StructuredOutputModelTrait;

    public string $feature;
    public bool $positive;
}

$message = $client->messages->create(
    maxTokens: 1024,
    messages: [['role' => 'user', 'content' => 'Classify: The new search is slow.']],
    model: 'claude-opus-5-6',
    outputConfig: ['format' => Feedback::class],
);
```

Two additions qualify the class: the `StructuredOutputModelTrait` trait and the `StructuredOutputModel` interface.